Will editing an internal app lock colleagues out while Anthropic looks at the edit? For an app that only your Claude Console organization's members sign in to, it won't: they can continue signing in during a change's review. An organization that receives invoices from Anthropic has it simpler, since its edits aren't reviewed. In Sign in with Claude (beta), the first behavior belongs to organization-only apps and the second to invoiced billing.